A researcher runs Claude Code interactively in a terminal inside a throwaway container, in a session where the mode that skips nearly all checks is available. He asks Claude to plan first and expects something to vet its exploratory commands. They run straight through instead.

Claude Code's plan mode handles shell commands according to the first of several cases that matches the session, and his case comes first. In an interactive terminal session with bypass permissions (`bypassPermissions` mode) available, planning commands can run without a permission prompt and without review by the auto mode classifier, the model that otherwise checks actions in his place.

Because this case outranks the others, the `useAutoModeDuringPlan` setting doesn't bring the review back. A shell command run during planning can change files, so being in plan mode doesn't protect them here.